**The tunnel page in claude.ai has no "Connect tokens" section. Is the page broken?**

A missing **Connect tokens** section is one of the marks of a research preview MCP tunnel. The page for such a tunnel gives it away in any of these ways:

- It shows a **Beta** badge.
- It shows **Beta token**.
- It has no **Connect tokens** section.

Any one of them is the sign, so you don't need to see all three. The distinction matters when you want to add another MCP server to a tunnel in Claude Enterprise: if you already have a research preview tunnel, read the "Upgrading from research preview" guidance first, before you add a route or a connector.